**Is there a setting to get a public `sub` instead of a pairwise one? Discovery for signing in with Claude lists both.**

Your app gets a pairwise `sub` every time. The discovery document for signing in with Claude (in beta) does show two subject types:

```
subject_types_supported: public, pairwise
```

Seeing `public` there doesn't mean your app will receive that kind. The `sub` claim, the subject identifier in the ID token, is always pairwise for apps that use this feature. If your OpenID Connect library or your own account code makes assumptions based on the subject type, write it for `pairwise` and disregard the `public` entry in `subject_types_supported`.